**Do I need to map model IDs by hand when the Claude apps gateway points at Claude Platform on AWS? We'd like to offer Opus 5.6.**

For most built-in models you don't. Claude Platform on AWS resolves first-party model IDs, so they route to an `anthropicAws` upstream with no `models:` block in `gateway.yaml`.

Opus 5.6 and Sonnet 5.6 are exceptions. To offer either one, add the top-level `models:` block, and in each entry's `upstream_model` map set the `anthropicAws` key to the first-party ID. The angle-bracket values here are placeholders:

```yaml
models:
  - id: <model-id>
    upstream_model:
      anthropicAws: <first-party-model-id>
```

The `anthropicAws` provider itself requires Claude Code v2.1.198 or later.